**Decision Guide: Choosing a Receiver for Zoom Rivet with User OAuth**

This guide draws on the Rivet SDK skill of the partner-built Zoom plugin for Claude (repository anthropics/knowledge-work-plugins), which validated its advice against Zoom's Rivet repositories.

**Why are auth and receiver decided together?** In the lifecycle the skill confirmed, both are supplied at the same moment: a module client is created with auth options plus receiver options. Handlers get registered ahead of or near startup, and `client.start()` then bootstraps the receiver/server. The skill also describes Rivet as an orchestration layer in which OAuth helper behavior is embedded in the client lifecycle, next to typed endpoint wrappers for API operations and webhook consumer methods for events.

**If the app uses User OAuth:** choose the receiver deliberately. The skill states that how User OAuth behaves depends on which receiver is chosen.

**If the receiver is `AwsLambdaReceiver`:** plan for its limitations. The skill says they must be handled explicitly.

**Whichever combination is selected:** record it. The skill recommends a local compatibility table that crosses four dimensions:

```
rivet_version x modules_used x auth_flows x receiver_type
```

The four names stand for the Rivet version, the modules in use, the authentication flows and the kind of receiver. An app that pairs User OAuth with `AwsLambdaReceiver` would have those choices under `auth_flows` and `receiver_type`, side by side with the version and modules they were used with.